`PROXY_IMAGE` and `TUNNEL_CLIENT_IMAGE` are the `.env` variables that pin custom images in a Docker Compose install of a Claude Enterprise MCP tunnel. `PROXY_IMAGE` is for `tunnel-gateway`, and `TUNNEL_CLIENT_IMAGE` is for `tunnel-client`. Write each value in the form `<repository>@<digest>`, and set the variable for each image that you built with the forward proxy's CA. Also sign in to your registry on each host.